**Repositories are added, but Code Review was never confirmed**

An admin may pick GitHub repositories for Claude Code's Code Review and then dismiss the **Choose what Claude does on these repositories** dialog without clicking **Turn on**. The repositories don't need adding a second time, because they remain in place. What is left is enabling the feature itself. The control for that is the one that began setup: the switch under **Review** in Organization settings > Claude Ship on claude.ai.